A Legacy ZDR (legacy zero data retention) arrangement creates the first task in a migration from `claude-opus-5-5` to `claude-fable-5-2`. Claude Fable 5.2 requires 30-day data retention unless Anthropic expressly authorizes otherwise, so enable 30-day retention for the workspace or confirm eligibility with the Anthropic account team before anything else. Check rate limits too before production traffic moves. Claude Fable 5.2 has its own limit, separate from Claude Opus 5.5's, with lower token limits at each tier.